**Several of my teammates never linked a Claude account. I assumed they can't message Claude Tag privately in Slack at all. Is that right?**

Not quite. Someone who hasn't connected a Claude account can send Claude Tag a one-to-one direct message for a limited time, and your organization pays for it. Slack guests are left out of this.

Such a DM isn't personal in the way it is for a connected user. It runs as Claude Tag itself. Its access comes from access bundles, which are the sets of connections, repositories, domains, plugins and instructions set up for Claude Tag. The DM gets whichever bundles a channel created by that person in that workspace would get. No personal connectors are involved.